Claude Opus 5.5 alone at `medium` effort had the highest cost per passed attempt, $6.63 USD, on Anthropic's 134-task coding benchmark on Claude Managed Agents (October 21 to 23, 2026). Adding Claude Haiku 5.5 subagents at `medium` brought it to $4.86 USD with no added prompt and $4.81 USD with a delegation prompt as the orchestrator's system prompt. Claude Opus 5.5 alone at `low` came in at $2.92 USD, though it passed the fewest attempts, 63.0%. The amounts are list-price token costs with 5-minute prompt caching and leave out session runtime.